**A first session with Claude Cowork, in order**

This timeline follows a new user who has installed the Claude desktop app and switched into Claude Cowork mode.

**On first opening.** Anthropic's Claude Cowork product guide sets out three items: connecting apps, reviewing the permissions model, and granting folder access, the last of which is optional.

**While connecting apps.** The user authenticates the MCP connectors they use most. These connect Claude Cowork to apps, with Slack, Gmail, Drive, Asana, and GitHub among the options. Later, whenever a task implies a connector, Claude Cowork suggests it.

**At any point the user wants standing preferences.** Global instructions apply to every Claude Cowork session and suit a preferred tone, an output format, or background on the user's role and team. The user opens Settings > Claude Cowork in the desktop app, clicks "Edit" beside Global instructions, types the text and saves it.

**In the first ten minutes.** The guide recommends handing over one real task that the user was about to do, and advises against a toy prompt. It suggests three starters:

- a status update drafted from last week's messages in one Slack channel
- a one-page brief from a folder of PDFs
- a messy spreadsheet with its columns cleaned and a chart produced

According to the guide, a single real task reveals more than ten demos about where Claude Cowork is strong, where it is weak, and what context it needs.